**Q: Removing one Zoom cloud recording file and removing a whole meeting's recordings are separate permissions, yes?**

Yes, they are listed under different scopes. The granular OAuth scopes reference in the partner-built Zoom plugin, part of Anthropic's knowledge-work-plugins repository, assigns `cloud_recording:delete:recording_file` to "Delete a recording file for a meeting or webinar". It assigns `cloud_recording:delete:meeting_recording` to "Delete meeting or webinar recordings".

Both scopes come in three forms: the base name, an `:admin` variant and a `:master` variant. For the single-file endpoint, those variants are `cloud_recording:delete:recording_file:admin` and `cloud_recording:delete:recording_file:master`. For the meeting or webinar endpoint, they are `cloud_recording:delete:meeting_recording:admin` and `cloud_recording:delete:meeting_recording:master`.